A platform engineer at a game studio, Tomasz, was scripting a reorganization. He needed to switch how his organization's central Claude Code settings were run and also reshuffle the ranking of its groups. His worry was a half-finished state, with one change saved and the other lost.

The Update Claude Code Managed Settings Configuration endpoint, part of the beta organization section of the Claude API, handles this case:

```
POST /v1/organizations/claude_code/managed_settings/configuration
```

This endpoint changes the organization's Claude Code managed settings mode, the RBAC (role-based access control) Group order, or both, in one atomic write. Atomic means the write is applied as a single unit, so Tomasz could send both changes together in one request. On another day, when only the group order needs adjusting, the same endpoint can change just that, and it can likewise change only the mode.